**Q: Does Anthropic have a reference sandbox I can look at?**

Yes, in the demo harness for autonomous scanning that comes with the repo accompanying Anthropic's guide "Using LLMs to secure source code" (May 27, 2026). The harness `README.md` is where to look. In this implementation, both the agents and the targets run in gVisor-isolated containers, and egress (outbound network traffic) is locked to the model API. The target, meaning the code being scanned, is built from a Dockerfile pinned to a specific commit. The setup phase is handled by the script `setup_sandbox.sh`.